**Q: We set up our workspace's safety data bucket recently on Claude Platform on AWS. Older flagged messages return 404 from the Safety Cases API no matter how often we retry. Related?**

It could be. A message sent before the workspace began using its safety data bucket is one possible cause of a lasting 404.

On Claude Platform on AWS and Claude Models on Google Cloud (Anthropic managed), the other possible causes include:

- The message expired or is no longer flagged.
- No Safety Case of yours lists it.
- It was sent with a user profile.
- It predates the availability of message reads (requests to read a flagged message) on your platform.
- No stored copy of it exists.

In that last case, the read can return either a 404 or a response with no content, so handle both outcomes.